How do you know that an AWS account, Google Cloud project, or Azure subscription was linked successfully? Its page in Anthropic's Verification Portal carries the status **Linked**. You arrive at that page by clicking **Done**, which comes after the portal says that the account is linked and after you follow any remaining prompts. The whole sequence starts, once verification access has been granted in your cloud, with a click on **Verify**.